In spring, a golf-course booking service cut an agent tool out of its server configuration and rotated the key that vouches for its agents. Now it wants to start last winter's version from the folder that was set aside back then.

That folder predates both changes. In self-hosted Claude Managed Agents, an old release's files can bring back access that the operator removed, along with an earlier signing key. The key matters for workload authorization grants, the beta feature in which the server signs a short-lived JWT for each agent and trades it for an OAuth access token. Whoever holds the signing key can sign as any agent.

The operator therefore edits the old release's files first, repeating each access removal and the signing key change there. The old release starts only after those edits are made.